Wait a minute and resend if the Messages API rejects your bucket test because storage isn't ready yet. On Claude Platform, you confirm an Enterprise Frontier Safeguards (EFS, beta) customer-owned bucket by sending requests that contain nothing sensitive, authenticated with a credential belonging to the workspace that uses the bucket. The response that calls for a retry after a minute is a 503 error whose code is `storage_not_ready`.